Dana, a staff engineer, has a software problem that AI tools have never handled reliably for her team, and the work would need an agent to keep going for a long stretch. She wants to know which tier of Anthropic's models sits at the top. In its article of July 24, 2026 on choosing a model, Anthropic named Mythos as its most capable model class, with frontier capabilities across domains. It described the class as especially capable at coding, long-running agent tasks, and solving problems AI has not reliably handled before, the three things Dana's project involves. The Mythos class ships in two packages of the same underlying model: Claude Mythos, limited to organizations under Project Glasswing, and Claude Fable, which carries additional safeguards for use by the general public.